Lucia runs a two-person startup, has asked for three agents, and has no idea how to describe each one's job. Choosing Guided in the multi-agent-swarm plugin's launch command walks her through it. This Claude Code command appears in the command-development skill of Anthropic's plugin-dev plugin.

Guided mode has Claude loop over each agent, from 1 to the count chosen earlier, and ask four questions with the AskUserQuestion tool:

1. **Agent name**, with suggestions such as auth-agent, api-agent, ui-agent and db-agent.
2. **Task type**: Authentication, API Endpoints, UI Components, Database, Testing or Documentation.
3. **Dependencies**: "What does [agent-name] depend on?"
4. **PR base**, the base branch for the pull request: main, staging or develop.

With three agents, Lucia goes through the set three times. The command tells Claude to store all task information for each agent, which is then used to generate the task list.